**One result for each request, with `tool_choice` left out**

To cope with responses that may request several tools, the two-tool calendar agent in Anthropic's Python tutorial calls `claude-opus-5-6` without passing `tool_choice` at all. It answers every tool request in a response with a matching result block, so the number of `tool_result` blocks equals the number of `tool_use` blocks. These are gathered as the code walks through `response.content` and are sent together as the content of a user message. The list that gathers them is `tool_results`:

```python
messages.append({"role": "user", "content": tool_results})
```